Showing a session's status, agent config, tools and outcome evaluations in Deal Desk's right rail depends on repeated polling of `client.beta.sessions.retrieve(id)`. Removing a session, through a Delete button that first asks for confirmation, depends on `client.beta.sessions.delete(id)`. Participants in Anthropic's Claude Managed Agents workshop (cwc-workshops repository) write the first as TODO 4 and the second as TODO 7, and both handlers live in one file, `app/api/session/[id]/route.ts`.